The ERP (enterprise resource planning) row of `known-systems.md`, a reference file in the Claude for Manufacturing plugin's `custom-connector` skill, lists the ERPs that plants actually run: SAP S/4HANA and ECC, Infor M3, Infor CloudSuite/LN, Epicor Kinetic, Plex, Global Shop, JobBoss and E2. According to the file, most of these have REST or OData APIs, and SAP exposes OData services and the BTP layer. It adds a caution that API access is sometimes a separately priced license tier.